# Troubleshooting: Claude isn't answering a comment on a Claude Code artifact

**Symptom:** a comment on an artifact (a page Claude Code published to claude.ai) gets no reply from Claude. Automatic replies rely on a comment watch, which needs Claude Code v2.1.228 or later. Check these causes.

**You didn't activate the thread.** Claude replies to or resolves only threads you activated by sending it a comment. Unactivated threads stay open until a person resolves them on the page.

**The comment came from another editor.** Such a comment can reach a session on your computer, and Claude can read the thread unprompted. Answering there becomes possible after you send your own comment to Claude in that thread.

**The session is in plan mode.** Claude holds its reply until you leave plan mode and ask it to read and reply. The notice `Comments are waiting on Artifact: <name>` signals this, but it may not show for each comment.

**Other editors hit the hourly limit.** Once they have produced 60 comments or thread activations on the artifact within an hour, Claude skips their new comments there until that hour's comments age out.

**You stopped the task in `/tasks`.** That stop survives republishing and resuming the session. Asking Claude to resume replies on the artifact is possible but doesn't always work.

**The watch ended.** Look for `Stopped watching Artifact: <name>` followed by `(idle)`, `(connection lost)`, or `(made room for a newer watch)`. Ask Claude to republish the artifact, which restarts the watch. Watches that Claude Code started on its own can end after several hours without activity.